**Rules in the policy file stopped applying after a script was added**

Leila kept her company's baseline Claude Code rules in the managed settings file and added a script for a few computed extras. Now only the extras apply.

The script is a `policyHelper`, an executable that computes managed settings. When it emits `managedSettings`, that object becomes the managed settings source for the run. Claude Code reads cross-source keys from it, doesn't merge parent settings from an embedding host, and ignores the MDM, file, and HKCU sources. The helper therefore has to emit Leila's baseline too.

Exceptions include:

- `forceRemoteSettingsRefresh`: the startup check runs before the helper and reads any admin source.
- `enforceAnthropicSignIn`: read from the MDM policy or managed settings file.
- `inferenceIdpOidc` and its gateway address: read from the MDM policy or managed settings file that names the helper.